**Computer toolset images and model limits**

The computer toolset, in beta in Claude's Python and TypeScript SDKs, turns the result of a `screenshot` or `zoom` call into one image block for Claude. The SDK doesn't resize that image. If it's over the limits of the model in use, the Claude API rejects it. Sizing images is therefore part of the work of the driver, the code you supply to operate the desktop.